Account restriction and account termination are two of the actions Anthropic may take in response to copyright infringement notices about people using Claude. They apply to repeat infringers, and only in appropriate circumstances. These measures are part of the appropriate action that Anthropic takes under the U.S. Digital Millennium Copyright Act (DMCA) or applicable local copyright laws, as well as the EU Digital Services Act.